Access Transparency gives eligible customers an audit record, through the Compliance API, of human access to their organization's covered content by Anthropic personnel. To request it, a customer contacts their Anthropic account representative. The same contact answers a second question: whether Access Transparency is currently enabled for the organization.